**Data problems on the short Operations page**

Data problems is the eighth part of the short Operations page made by the morning-plant-pulse skill in the Claude for Manufacturing plugin. It is collapsed, and it covers these items:

- waiting on a decision
- other gaps
- run assumptions
- part-number normalizations
- "Mismatched records · N", for classes 1–5 and 8 only
- integrity flags
- checked, nothing wrong